**Q: My nightly job calls Claude Code with `-p`, and it has started failing because the OAuth token expired. There's no prompt where I could type /login, so how am I supposed to fix it?**

If the `-p` command uses a saved login, start `claude` interactively in the same environment, complete `/login` there, and rerun the command. An Agent SDK program that relies on a saved login recovers the same way from a revoked or expired OAuth token.

Automation that can't sign in interactively should use another credential. One option is to authenticate with `ANTHROPIC_API_KEY`. The other is a long-lived token, which you generate with this command and supply through the `CLAUDE_CODE_OAUTH_TOKEN` environment variable:

```bash
claude setup-token
```